`unpause` returns a paused scheduled deployment in Claude Managed Agents (beta) to its cron schedule, starting from the next scheduled occurrence. Triggers that fell inside the pause are not backfilled. An hourly deployment paused from 9:30 until 12:30 skips the 10:00, 11:00 and 12:00 runs and fires again at 13:00. The Python SDK call is:

```python
client.beta.deployments.unpause(deployment.id)
```